**Catching long queue waits on on-demand runners**

When the slowest 1% of sessions wait more than 160 seconds for a runner, the 0.99 quantile of the orchestrator's queue-wait histogram over 10 minutes crosses 160:

```text
histogram_quantile(0.99, sum by (namespace, le) (rate(claude_code_self_hosted_orchestrator_session_queue_wait_seconds_bucket[10m]))) > 160
```

With `for: 5m` and severity `warning`, this is the alert called `ClaudeOrchestratorQueueWaitHigh`. It belongs to Claude Code self-hosted environments, available in public beta to Team and Enterprise plans, and suits only setups where the autoscaling orchestrator launches runners on demand. You can load it into Prometheus without changing a namespace.